`evaluated_permission` and `evaluation` are the two fields that record a tool call's permission check in Claude Managed Agents (beta). They appear on `agent.tool_use`, `agent.mcp_tool_use`, and `agent.custom_tool_use` events under any permission policy. `evaluated_permission` holds the outcome: `"allow"`, `"ask"`, or `"deny"`. `evaluation` is an object whose `type` names the policy behind that outcome. `{"type": "always_allow"}` goes with `"allow"`, and `{"type": "always_ask"}` goes with `"ask"`, as in this event excerpt:

```json
{
  "type": "agent.tool_use",
  "name": "bash",
  "evaluated_permission": "ask",
  "evaluation": {"type": "always_ask"}
}
```